A product designer who also tidies up front-end code is working in Claude Code when a notice says that an account has been put on hold. He starts drafting a message to a teammate asking what command will clear it.

The next step is already in the notice: a link. Claude Code can show any of these three hold messages, two of which name a Claude Design account:

- `This account is on hold and can't sign in`
- `This Claude Design account is on hold`
- `The account signed in to Claude Design is on hold`

For all three, he opens the link included in the message. It leads to the details of the hold and to the option to appeal. The same recovery step applies in the Claude Code CLI, the Desktop app, and cloud sessions, because all three wrap the same CLI.